**`$packageManagers` in `allowedEgressHosts`**

`$packageManagers` is a special `host` value for `allowedEgressHosts`, the Claude Desktop on 3P (third-party deployments) key that lists hosts for chats, tasks and Code's sandbox. It stands for GitHub and common package sites such as npm and PyPI. Because it includes `github.com`, a command that can reach it can also send data there, with any account.

```json
{"host": "$packageManagers"}
```